Priya maintains the booking system for a chain of yoga studios. She has started using Claude Code and knows that it can be extended, but she has no idea which extensions suit her particular project. Generic lists of tips don't help, because they know nothing about her code.

The Claude Code Setup plugin is meant for this case. It analyzes a codebase and recommends tailored Claude Code automations, including hooks (automatic actions), skills (packaged expertise) and MCP servers (external integrations). Because the recommendations follow from an analysis of her own repository, they are tailored to it.

The plugin lives in the folder `plugins/claude-code-setup` of the GitHub repository anthropics/claude-plugins-official. In that repository, `/plugins` holds the internal plugins developed and maintained by Anthropic. Priya can ask for the analysis in plain words:

```
"recommend automations for this project"
```